**Moving a travel planner to Amazon Bedrock**

A trip-planning app has an agent that looks up museum hours and reads venue pages. The company decides to run it on Amazon Bedrock, and a developer assumes that the online lookups will carry over unchanged.

They won't. Claude Managed Agents is available in beta on Amazon Bedrock, but two built-in tools are missing there: web fetch (`web_fetch`, which retrieves content from a URL) and web search (`web_search`, which searches the web).

Searching has an alternative on Bedrock. The agent can use AWS's Web Search Tool through Amazon Bedrock AgentCore Gateway, which can take over the museum-hours lookups. The step that reads a specific venue page relied on `web_fetch`, so the developer cannot count on that built-in tool after the move and has to rethink that part of the planner.